Before choosing a model for a museum audio-guide script writer, the team lists one requirement: when a safety classifier declines a prompt about a wartime exhibit, the API itself should try another model.

That requirement points to server-side fallback, a beta feature on the Claude API and on Claude Models on Google Cloud (Anthropic managed), enabled with the `fallbacks` field and the `server-side-fallback-2026-07-01` beta header. Ten models support it:

- Fable: `claude-fable-5-2`, `claude-fable-5-1`, `claude-fable-5`
- Mythos: `claude-mythos-5-2`, `claude-mythos-5-1`
- Opus: `claude-opus-5-6`, `claude-opus-5-5`, `claude-opus-5`
- Sonnet: `claude-sonnet-5-6`, `claude-sonnet-5-5`

The team checks its candidate's exact ID against these ten, because support goes by version. `claude-sonnet-5-5` qualifies, for example, and so does `claude-opus-5`.